Cleaning up after a finished product line, a furniture maker's developer tries to delete an old collection of repositories and plugins that Claude used in Slack. The deletion is refused. Detaching it from the design channel is refused too, yet detaching it from the default settings page works.

The collection is an ordinary Claude Tag Bundle, meaning neither the on-call Bundle nor a channel's own Bundle. Claude Tag read-only mode treats it according to location. On a channel, group direct message, or workspace, attaching and detaching are refused, and so is deleting the Bundle while it is attached to one of those. Anywhere else, such as the Slack defaults (Claude Tag's **Slack** page in claude.ai), attaching and detaching are allowed.

These rules cover manual changes in claude.ai and Slack. The Claude Tag API is in beta, for Claude Enterprise organizations only.